Agent Skills, Anthropic's folders of instructions, scripts, and resources that Claude loads when needed, received three additions in an update dated December 18, 2025. Anthropic announced that it had added organization-wide management for skills, added a directory featuring partner-built skills, and published Agent Skills as an open standard for cross-platform portability.